**Which S3 prefixes should I watch to catch an EFS outage?**

*Terse version: customer-owned bucket, Amazon S3, want something observable on our side.*

Watch `slab/` or `safeguards-data/slab/`. While you send requests, look for new objects arriving under those prefixes. That is the way to notice that a customer-owned bucket for Enterprise Frontier Safeguards (EFS, in beta) has stopped working.

The Admin API offers two related fields in the bucket's `status`: `healthy`, the outcome of the latest check, and `last_checked_at`, the time of that check. They shouldn't be your only signal. If a day's check reaches no result, both keep their earlier values, and `healthy` can go on saying `true` for a broken bucket. Tie the prefix check to periods when requests are actually being sent.